**My Pinecone index is loaded, following the Claude Cookbook example. Do I now search it by sending keywords?**

The February 2024 Python notebook on retrieval-augmented generation with Pinecone searches with a vector rather than keywords. It takes a natural language question, embeds it with Voyage's `voyage-2` model, and queries that embedding against the populated index. What comes back are semantically similar product descriptions, meaning those close in meaning to the question.

```python
USER_QUESTION = (
    "I want to get my daughter more interested in science. What kind of gifts should I get her?"
)

question_embed = vo.embed([USER_QUESTION], model="voyage-2", input_type="query")
results = index.query(vector=question_embed.embeddings, top_k=5, include_metadata=True)
```

`vo` is the Voyage client and `index` is the connected Pinecone index. The question is embedded with `input_type="query"`, while the stored descriptions used `input_type="document"`.